**Support thread: three failed lookups for one channel**

*Product: Claude Tag API (beta, Claude Enterprise organizations only), which manages Claude Tag in Slack.*

**Developer:** I filtered with the query parameter `slack_channel_id`, using the `slch_` value from an earlier response, and got `400`. The API gave me that ID. Why is it refused?

**Support:** In a query parameter, `slack_channel_id` expects the ID that Slack assigned, starting with `C` or `G`. A `slch_` value has the wrong first letter. The workspace parameter behaves alike: `slack_workspace_id` takes Slack's team ID, starting with `T`, or `E` for an Enterprise Grid, and rejects `slws_` values.

**Developer:** Switched to Slack's ID. My code sent `slack_channel_id=C0123abcd`, and it's `400` again.

**Support:** Something is lowercasing the value. After the first letter, only capital letters and digits are allowed, and the whole ID can't exceed 32 characters. Those checks also apply to Slack IDs sent under `slack` in a request body.

**Developer:** That fixed it. Last one: a separate request using an API-issued channel `id` returns `404` instead.

**Support:** The status tells you which kind of problem it is. An `id` that isn't a valid identifier of its kind gives `400`. A `404` for a valid channel or workspace `id` means that it names none of your organization's. If the request also includes a Bundle ID, check that too: a Bundle that doesn't exist or belongs to another organization gives `404`, and a well-formed request receives it even when it contains other errors.